Ravi is building a desktop coding agent. His testers want two things: release steps that apply only to one repository, and personal commit-message habits that follow them into every project.

Agent Skills, the open standard for directories containing a `SKILL.md` file, covers both needs in its first integration step, discovery. At session startup, the agent finds all available skills and loads their metadata. Most locally-running agents scan at least two scopes, a scope being the base location where the search happens:

- Project-level, relative to the working directory, holds skills specific to a project or repository.
- User-level, relative to the home directory, holds skills available across all of a user's projects.

Ravi scans both when a session begins. The release skill belongs in the project scope, and the commit-message skill belongs in the user scope.